`access_token` and `refresh_token` both come back with new values when a token refresh succeeds in Claude Platform Linked billing (beta). The returned `refresh_token` replaces the one you sent, and the access token you had before stops working within a few minutes. Lifetimes are reported in seconds. In Python, with `response` holding the reply from `https://auth.claude.com/v1/oauth/token`:

```python
tokens = response.json()
new_access = tokens["access_token"]
new_refresh = tokens["refresh_token"]
access_seconds = tokens["expires_in"]
refresh_seconds = tokens["refresh_token_expires_in"]
```